`BetaOutputConfig` holds the task budget for a Claude API request in the Anthropic C# SDK. Its `TaskBudget` property takes a `BetaTokenTaskBudget`:

```csharp
new BetaOutputConfig
{
    TaskBudget = new BetaTokenTaskBudget { ... }
}
```

Task budgets are a beta feature. The request is therefore built with types from `Anthropic.Models.Beta.Messages` and sent through `client.Beta.Messages.*` instead of the non-beta `client.Messages.*`.